**Back in the day, stuffing hundreds of tools into a request was said to wreck accuracy. Did Anthropic's 502-tool test settle that?**

It can't settle that question. In the August 19, 2026 test on Claude Sonnet 5, every run answered 15 to 18 of 20 triage issues correctly, from 7 tools up to 502, with tool search or without it. However, the agent's own two tools were always loaded, and every tool call went to one of them.

No run called a tool from the added catalog, and none called the tool search tool. The job never exercised picking or finding a catalog tool, so what the test measures is the cost of carrying unused tool definitions.